A support engineer, Dinesh, is reading a customer's Windows status report. He needs to pick out the credential stores that are exposed because of a permission the sandboxing tool itself left behind.

Anthropic Sandbox Runtime (srt) on Windows (alpha) lists such paths among the `unprotected` items, and the `profile_exclusion_unprotected` warning names them first. Two fields identify them. The first is `protectedExclusion: true`. The second, `entry`, says where the leftover permission sits: `explicit` when the entry is on the object itself, and `inherited` when it is a copy handed down from a directory above that could not be taken off the object.

Dinesh may also see `staleAllow` items, which are paths that have left the profile read grant but still carry an earlier run's allow. These have the same two fields, with `protectedExclusion: false`, since they are not on the exclusion list.